An operations manager who does not write software asked whether AI agents at technical firms stay with the developers. At the trading firm Optiver they reach beyond engineering. Anthropic's case study on Optiver reports that the firm has opened agentic AI tools, including Claude, to every employee. To support that access, AI champions help colleagues find uses for the tools and build skills. Michael Lepa, Head of Technology Ecosystem and Innovation at Optiver, described the effect: "It allowed people to adopt the same tooling that developers were using." Optiver's engineers build with Claude Code, and access to Claude now extends to all staff at the firm.